**Comparison: addressing one store, one memory and one memory version in the Claude Memory Stores beta API**

The Claude Memory Stores beta API gives each of its resources a path for a single item. The three paths differ in the identifiers that they need and in the operations offered on them.

| Resource | Single-item path | Retrieve | Update |
|---|---|---|---|
| Memory store | `/v1/memory_stores/{memory_store_id}` | GET | POST |
| Memory | `/v1/memory_stores/{memory_store_id}/memories/{memory_id}` | GET | POST |
| Memory version | `/v1/memory_stores/{memory_store_id}/memory_versions/{memory_version_id}` | GET | none listed |

Retrieval works the same way for all three: a GET request to the item's path returns that item. Updates to a store and to a memory both use POST on the item's own path. A memory's path also accepts DELETE, which deletes that memory.

The identifiers are where the paths diverge. A store needs only `{memory_store_id}`. A memory needs the store's identifier and `{memory_id}`. A memory version needs the store's identifier and `{memory_version_id}`, but no `{memory_id}`, because the `memory_versions` segment hangs directly under the store and not under an individual memory.

The same placement shows in the listing endpoint for versions, `GET /v1/memory_stores/{memory_store_id}/memory_versions`, whose path names only the store. In the URL structure, then, `memories` and `memory_versions` are sibling segments beneath one memory store.